An infrastructure engineer named Tomasz runs Claude Code sessions on his company's own runners. After a night of heavy activity, he wants to know which environment and runner handled the work, and whether people or a schedule started it.

For sessions in a self-hosted environment, Claude Code's OpenTelemetry metrics and events carry three attributes that answer this:

- `ccr.environment.id` is the environment ID, such as `ccpool_...`. It is included when available and requires v2.1.341 or later.
- `ccr.runner.id` is the ID of the self-hosted runner that runs the session. It requires v2.1.341 or later and is controlled by `OTEL_METRICS_INCLUDE_SESSION_ID`, which defaults to true.
- `client.platform` says where the session was started from, such as `web_claude_ai`, `scheduled_trigger` or `unknown`. It requires v2.1.345 or later.

Tomasz groups the night's data by runner ID and then splits it by `client.platform`.